**Why a Claude Console page may have a different name**

A page that no longer appears under its familiar name in the Claude Console may have been given a new name or combined with another page. According to Anthropic's changelog, this happened to a few pages. The renaming and merging came with the Claude Console's new navigation, the update that replaced the long scrolling sidebar list with grouped sections.